**`allowWrite` in `SandboxFilesystemConfig`**

`allowWrite` is an optional `string[]` property of `SandboxFilesystemConfig` in the TypeScript Agent SDK. Each entry is a file path pattern that is allowed write access in sandbox mode, the mode that `enabled: true` turns on for command execution. Its default is `[]`. `SandboxFilesystemConfig` is the type of the `filesystem` object inside the `sandbox` option of `query()`, so the property is set there:

```typescript
options: {
  sandbox: {
    enabled: true,
    filesystem: { allowWrite: ["/tmp/build"] }
  }
}
```